**Do I need to learn some special syntax to reach the Samsara Assistant from Claude? I assumed it would take structured commands.**

No special syntax is needed for that. With the Samsara MCP plugin, which connects Claude to your Samsara account, you can ask the Samsara Assistant a question in plain language, and what comes back is a written answer. The plugin's listing in the Claude marketplace names this as one of the things users can do, and one of the five tools that the plugin provides is called `samsara_assistant`.